A contractor itemizing costs for a client wants to know whether the reasoning scrolling past on screen is charged differently from the final summary. In Claude Code it is not, according to Lydia Hallie's article of July 7, 2026. The tokens Claude generates during a task fall into three categories. Thinking is the reasoning streamed before and between actions. Tool calls are structured blocks naming a tool like `Read` or `Edit` and its arguments, which Claude Code parses and executes. Text to the user is the plan, progress updates and the summary at the end. All are ordinary output tokens from the same loop, billed at the same rate. Thinking tokens also stay in context for the rest of that turn, so earlier reasoning becomes input when Claude moves on to writing code.